Five hundred product descriptions written by Claude in one asynchronous batch are useful only if each can be traced to its product. The Message Batches API handles this by echoing an identifier: the value given to a request at submission returns on that request's result. A developer can use the product code as that value. The field is `custom_id` on the request and `result.custom_id` on the result, used here in TypeScript to index outcomes.

```typescript
// client is new Anthropic(); messageBatch is a batch that has ended
const outcomeByProduct = new Map<string, string>();

for await (const result of await client.messages.batches.results(
  messageBatch.id,
)) {
  outcomeByProduct.set(result.custom_id, result.result.type);
}
```